**Which Ruby method downloads finished batch output?**

*Batch is done. I assumed the call was `client.messages.batches.results(id)`, but that isn't working in the Claude Ruby SDK. Name, please?*

The method is `results_streaming`. The Ruby SDK for the Claude API has no `batches.results` at all, so that call needs replacing. Pass the ID of the Message Batch and iterate with `each`:

```ruby
client.messages.batches.results_streaming(batch.id).each do |entry|
  puts "#{entry.custom_id}: #{entry.result.type}"
end
```

Every `entry` carries the `custom_id` that you gave the request and a `result` describing its outcome. Entries arrive in any order, so use `custom_id` to tell which request each one belongs to.